**A teammate told me Max subscribers got auto mode in Claude Code around the Opus 4.7 updates, and that the special startup flag went away. Is he right?**

He is right on both counts, and both changes came in Claude Code 2.1.111. That release made auto mode available to Max subscribers, with one condition attached: it applied when using Claude Opus 4.7. The same version also removed the flag requirement, so auto mode no longer needed `--enable-auto-mode` on the command line.